**Ending conditions and what still runs**

Ending conditions for a measured latency search on a Claude API workload number four. The plan is done: every lever has a measurement, and the sweep and combinations have run. The latency target is met. The budget or time has fallen to the amount held back. Or the person who approved the search says stop. After any of the first three, the closing stages still run, from choosing the two results through the final re-run. After a stop, nothing more is billed and the report presents what stands.